**Can we try 0.20.0 of self-hosted Claude Managed Agents and go back if we don't like it? I assumed new features stay off until we enable them.**

That assumption doesn't hold for dynamic workflows, which are on by default in self-hosted Claude Managed Agents 0.20.0. Once the first workflow run has happened, your only way back to the older release is to restore a backup, and everything written after that backup is lost.

To keep this from happening during your trial, set the server setting `workflows.enabled` to `false` and leave it there until you've decided to stay on 0.20.0. On Kubernetes, server settings belong under `server.config` in the server values file, `cma-server-values.yaml`. On Docker Compose they go in `compose.config.yaml`. Edit only the new release's copy, because the old release doesn't start with a setting it doesn't support.